**Usage counts and Remote Control hosting from your own app**

Session, message and token counts like those from Claude Code's `/stats` command can be computed in code from local transcripts. In the TypeScript Agent SDK, that job belongs to `readUsageStats()`. A different need is serving local folders over Remote Control from inside an application, and the functions for it come from calling `loadRemoteControlHost()`. Install Agent SDK v0.3.354 or later before using either one, and keep in mind that both are alpha.